A technical writer wants a sandboxed documentation generator on Windows to read a folder of reference material and to write into her project folder. She needs to know which rights each setting grants.

In Anthropic Sandbox Runtime (srt), whose Windows support is alpha, each list becomes an NTFS access control entry (ACE):

```json
{
  "filesystem": {
    "allowRead": ["C:\\reference"],
    "allowWrite": ["."]
  }
}
```

`filesystem.allowRead` becomes an inheriting `READ|EXECUTE` ALLOW ACE. `filesystem.allowWrite` becomes an inheriting `MODIFY` ALLOW ACE, meaning `READ|WRITE|EXECUTE|DELETE`, so the generator can create, modify and delete files inside the working tree. One right, `FILE_DELETE_CHILD`, is withheld from the write grant. That is defense-in-depth for the deny entries that `denyRead` and `denyWrite` stamp on paths, and it is not a guard on the tree root.